The place where Inference hooks run explains their reach. In a Claude Enterprise organization, the hook that asks the organization's AI security server for an allow or deny verdict operates on Anthropic's servers, once a request has left the client and before the model starts. Every governed request therefore gets the same treatment across all Claude products in the organization, and user devices need nothing installed or deployed. File checks, which are in beta, also run on Anthropic's side, but they cover only some uploads on claude.ai.